**I set `CLAUDE_CODE_DISABLE_NONESSENTIAL_TRAFFIC=1`, but Claude Code still added the official plugin marketplace on first launch. What did I miss?**

That variable doesn't stop the first registration of `claude-plugins-official`, which happens the first time a developer starts an interactive terminal session. Any one of these managed settings does stop it:

* A `strictKnownMarketplaces` allowlist that leaves the marketplace out
* A `blockedMarketplaces` entry that names it
* `CLAUDE_CODE_DISABLE_OFFICIAL_MARKETPLACE_AUTOINSTALL` set to `"1"` in the managed `env` block

If you use Claude apps gateway, the registration can run before the developer signs in. Deliver your choice in client-side managed settings as well as in the gateway policy's `cli` or `code` block.